Claude for Financial Services plugins, from Anthropic's `anthropics/financial-services` repository, show up in three ways once installed. The agents appear in Cowork dispatch. The skills fire automatically when they are relevant. Slash commands become available in the session, among them `/comps`, `/dcf`, `/earnings` and `/ic-memo`, and the user triggers these explicitly.